`usage.iterations` is not a one-row-per-model list. In Claude API responses under server-side fallback, a beta that hands a refused request to another model, an attempt that runs server tools contributes more than one entry, so the list can be longer than the number of models tried. An entry has this shape:

```json
{
  "type": "message",
  "model": "claude-fable-5",
  "input_tokens": 535,
  "output_tokens": 0,
  "cache_read_input_tokens": 0,
  "cache_creation_input_tokens": 0
}
```

The six fields give the entry's type, the model behind it, and its input, output, cache read and cache creation token counts.